The Print.com connector for Claude covers order management as well as catalogue browsing and pricing. A user can ask Claude about the details of a particular order or request information about their order history at Print.com. Print.com BV lists this feature as "Manage orders", and `get_orders` is one of the eight tools the connector provides.